Who decides when a long Claude API conversation gets summarized? Either the API or the developer can. An application that wants the summary to fire by itself at a set number of tokens uses threshold compaction, a beta feature. An application that wants to pick the moment itself uses on-demand compaction. Claude Platform supports both approaches alongside each other.